**`.claude` protection exceptions in Claude Code**

`.claude` is a protected directory in Claude Code, meaning each permission mode has its own rule for writes to it. A few locations are excepted, such as:

* Claude's own git worktrees under `.claude/worktrees/`
* The current session's own plan files in `~/.claude/plans/` or the `plansDirectory` you set
* A background session's own scratch directory, `~/.claude/jobs/<id>/tmp/`
* Markdown files in the project's auto memory directory, such as `~/.claude/projects/<project>/memory/`
* Markdown files in a subagent memory directory, such as `.claude/agent-memory/`

The two memory exceptions apply only in sessions started without `--restricted`.